Delegating part of a job to a subagent, spreading work across agents in a workflow, and consulting an advisor model are three things that the agent of a Claude Managed Agents session can do. The feature that enables them is multiagent orchestration. A developer who needs to follow or stop one of the participating agents works with its session thread, the thread in which that agent operates. Session threads can be interrupted, streamed, archived and listed.